A trader takes positions on whether real-world events will happen, and she has seen two similar-looking bets on different venues settle in different ways. Her question is how to keep track of what each one actually pays on. For event contracts firms, Anthropic's guide "The AI Investment Firm" names as the distinctive process "Reading each contract's rules and resolution source," the resolution source being what determines the outcome. The guide's recommended starting points with Claude for these firms are contract resolution, cross-venue pricing and newsflow. Applied to her desk, that means using Claude on how contracts resolve, on prices across venues and on incoming news, with each contract's own rules and resolution source read individually.